The **Request headers** of a Claude OpenTelemetry destination go out with every request that the Claude API makes to your observability platform. A typical entry is the platform's API key header. Put credentials only in header values and nowhere else in the destination. After you save the destination, the Claude Console doesn't show those values again.